After a website rebuild, a developer at a furniture retailer hears from marketing that the sales reported for their Bing ads look wrong. The store also closes some deals in its showroom and would like those counted. What he needs is a check of the tracking setup, which is the job of `microsoft-ads-conversion-qa`. This skill ships in Microsoft Ads Optimizer, the plugin that Automations.app lists in the Claude marketplace. It audits five areas of Microsoft Ads: Universal Event Tracking (UET), conversion goals, Microsoft Click ID (MSCLKID), CAPI and offline conversion readiness. The last area bears on the showroom sales. The skill audits these areas and is read-only, as are all 11 agent skills in the plugin. Selecting "Add to Claude" on the plugin's page brings it in.